A school yearbook club works with an agent from September to May, building page layouts and caption files a few at a time. The developer plans to collect everything in one pass at the end of the year.

That plan would lose the early pages. In Claude Managed Agents (beta), sandbox state, meaning the files and installed tools in the agent's environment, expires 30 days after the sandbox is created, however active the session is. A workflow that depends on those files should have the agent write its important artifacts to outputs before the window ends. A Python request for that:

```python
client.beta.sessions.events.send(
    session.id,
    events=[
        {
            "type": "user.message",
            "content": [
                {"type": "text", "text": "Write the finished layouts to outputs."},
            ],
        },
    ],
)
```

Conversation history survives until the session is deleted, but anything left only in the expired sandbox is unrecoverable.